# Glossary: MCP connector block types

The MCP connector (beta) lets a Claude Messages API request call tools on remote Model Context Protocol (MCP) servers without a separate MCP client. Three content block types are specific to its responses.

**`mcp_tool_listing`.** A record of the tools that a server returned when the API asked for them. It appears only under the `mcp-client-2026-09-15` or `mcp-client-2026-11-21` beta header, once for every server that the API queried while producing the response. Its fields are `type`, `mcp_server_name` (for instance `example-mcp`) and `tools`. Every item in `tools` describes one tool:

```json
{
  "name": "echo",
  "description": "Returns the text it receives.",
  "input_schema": {
    "type": "object",
    "properties": { "text": { "type": "string" } },
    "required": ["text"]
  }
}
```

**`mcp_tool_use`.** One call that Claude made to a server's tool. It carries an `id`, the tool's `name`, the `server_name` and the `input`:

```json
{
  "type": "mcp_tool_use",
  "id": "mcptoolu_014Q35RayjACSWkSj4X2yov1",
  "name": "echo",
  "server_name": "example-mcp",
  "input": { "param1": "value1", "param2": "value2" }
}
```

**`mcp_tool_result`.** The tool's output, delivered in the same response. Its `tool_use_id` repeats the `id` of the call, `is_error` is a boolean, and `content` is an array of `text` blocks, joined by `image` blocks when you get images from MCP tools:

```json
{
  "type": "mcp_tool_result",
  "tool_use_id": "mcptoolu_014Q35RayjACSWkSj4X2yov1",
  "is_error": false,
  "content": [{ "type": "text", "text": "Hello" }]
}
```

**Usage note.** Listing blocks, when present, occupy the first positions in the response's `content`. Select the block you want by its `type`, because `content[0]` may be a listing. The server field is spelled `mcp_server_name` in a listing and `server_name` in a tool use block.